**Where are risk reviews stored, and does my cleanup script clear them?**

*We delete old sessions nightly on self-hosted Claude Managed Agents. I figured that handles everything attached to them.*

Your script leaves the reviews behind. Risk detection keeps its reviews of sessions in your own database with no expiry, and a review stays after the session it covers is deleted.

The way to remove them after some time is the `risk_detection.retention_age` setting. Put a value in the server's settings file and apply the change. Choose the value carefully: the setting covers past checks as well as reviews, deletion begins about a minute after the change is applied, it can't be undone, and turning off risk detection doesn't stop it.